A software vendor ships a document-processing agent that each customer runs on its preferred cloud: some on AWS, some on Google Cloud, some on Microsoft. The developer wants old tool output dropped automatically, but only if that works everywhere the product is deployed.

Context editing, which clears selected content such as tool results or thinking blocks from the conversation history, is offered through the Messages API on all of these platforms:

- Claude API
- Amazon Bedrock
- Amazon Bedrock (bedrock-runtime)
- Claude Platform on AWS
- Claude Models on Google Cloud (Anthropic managed)
- Claude Models on Google Cloud (Google managed)
- Microsoft Foundry

Its status is beta on each one, and the required beta header is `context-management-2025-06-27`. For the agent's outdated tool output, the matching strategy is tool result clearing, `clear_tool_uses_20250919`, which runs server-side before the prompt reaches Claude.